For people who want expert insights placed directly inside their research and decision-making workflows, the Claude marketplace lists a plugin built for that purpose. It offers access to trusted expert knowledge in real time, according to its listing, with the material drawn from transcripts of expert interviews. The plugin is called Guidepoint.